A backend engineer named Wen is reviewing a colleague's change that gives the quickstart MCP server's `roll_dice` tool a visual dice display. She wants to confirm that the tool actually points at its interface, without reading every line of the JavaScript.

The display is an MCP App, interactive UI that an MCP server renders inside a Claude conversation, and the link to it is visible in the tool list. With the server running, she sends a `tools/list` request from a second terminal:

```bash
curl -sS -X POST http://localhost:3000/mcp \
  -H 'Content-Type: application/json' \
  -H 'Accept: application/json, text/event-stream' \
  -d '{"jsonrpc":"2.0","id":2,"method":"tools/list","params":{}}'
```

The `roll_dice` entry should end with a `_meta` object naming the `ui://` resource, here `ui://quickstart/dice`. A host that supports MCP Apps reads that same field to find which resource to fetch and render.